A backend developer named Wen is writing a small URL builder. It turned out the right address for saving agent notes on the direct Claude API, and for Google Cloud she simply swapped the hostname, which left her with an address that looks nothing like the documented one.

Wen is calling Create a Memory, the Claude API endpoint (beta header `agent-memory-2026-07-22`) that adds a text document to a memory store. On Google Cloud (Anthropic managed), changing the host to `claude.googleapis.com` is only half the job. The URL has two parts joined in order:

```
prefix:   /v1/projects/{project}/locations/global/workspaces/{workspace_id}/invoke
API path: /v1/memory_stores/{memory_store_id}/memories
```

The ordinary Claude API path follows `/invoke`, so `/v1` appears twice in the finished address. Anthropic's example uses `global` as the location, and Wen's builder can use that value too.